**Q: scvi-tools says "X should contain integers". I normalized my data before setup, as I normally would. I assume normalized input is what it wants, so why the error?**

Normalization is the likely cause of the error. scvi-tools requires raw integer counts, not normalized data, and the troubleshooting guide for the scvi-tools skill in Anthropic's bio-research plugin gives that same cause for both "X should contain integers" and "layer not found". The quick fix is to point the setup call at a layer named `counts` in your AnnData object, `adata`, so that the model reads the raw counts and not the normalized values in `adata.X`:

```python
scvi.model.SCVI.setup_anndata(adata, layer="counts")
```

The values in that layer have to be the raw integer counts, since that is the input scvi-tools requires.